To see a rule's warning for the first time, ask Claude to run `rm -rf /tmp/test` after creating the rule with `/hookify Warn me when I try to use rm -rf`. Any refinement happens in the file `.claude/hookify.warn-rm.local.md`, and further sample rules can be found under `${CLAUDE_PLUGIN_ROOT}/examples/`. These steps are the getting-started flow given in the help for the hookify plugin.